Up to 5 years is how long Anthropic keeps the contents of a research interview that a participant completed in December 2025. During that period the interview contents sit in Anthropic's secured back-end. This retention period applies to Anthropic Interviewer, the research survey tool that runs on the Free, Pro and Max plans of Claude. Someone who took part that month and wants to know how long their answers remain stored should take 5 years as the maximum.